Ravi works at a media company that builds on Google Cloud. He wants to tail one thread of an agent session using his gcloud login, and he is unsure where his project and workspace belong in the request.

For Google Cloud (Anthropic managed), the beta Managed Agents endpoint Stream Session Thread Events takes both in the URL path, on the host `claude.googleapis.com`:

```bash
curl https://claude.googleapis.com/v1/projects/$ANTHROPIC_GOOGLE_CLOUD_PROJECT/locations/global/workspaces/$ANTHROPIC_GOOGLE_CLOUD_WORKSPACE_ID/invoke/v1/sessions/$SESSION_ID/threads/$THREAD_ID/stream \
    -H 'anthropic-version: 2026-10-21' \
    -H 'anthropic-beta: managed-agents-2026-04-01' \
    -H "Authorization: Bearer $(gcloud auth application-default print-access-token)"
```

The project follows `/v1/projects/`, the location is `global`, and the workspace ID follows `/workspaces/`. After `/invoke` comes the usual route, `/v1/sessions/{session_id}/threads/{thread_id}/stream`. The Bearer token is the output of `gcloud auth application-default print-access-token`. Ravi then receives that thread's events as server-sent events.